**What's the colon suffix at the end of Claude URLs on Agent Platform, and what else differs from a plain Claude API call?**

That suffix selects the Agent Platform prediction endpoint for Claude Models on Google Cloud (Google managed). The URL finishes with `:rawPredict`, or with `:streamRawPredict`, which is a separate endpoint that exists for streaming.

Two other pieces move compared with the Claude API format. The model is named in the URL, whose path contains this segment:

```
.../publishers/anthropic/models/{model}
```

The API version goes into the request body as `anthropic_version`, with an underscore. The Claude API, and likewise Claude Models on Google Cloud (Anthropic managed), puts `model` in the body and sends a hyphenated `anthropic-version` header instead.